**Interview rubric: four questions on Claude Platform OAuth**

These questions test whether a candidate understands Claude Platform OAuth, the beta service in which people use their Claude account to approve what a product asks for. Strong candidates also mention that it might not be suitable for production use.

**1. "Our service calls Claude with our organization's credentials. Which OAuth app settings do we need?"**
The question has a false premise. A product that calls Claude for itself with its own organization's credentials needs no OAuth app. The app matters for features built on a person's approval, such as Signing in with Claude (sign-up and login with a Claude account) and Linked billing (customers pay through their own Claude organization).

**2. "What is an OAuth app, and which parts of it face the customer?"**
Expect three points. It is the product's registration with Anthropic. It gives the product a client ID. Its name, its logo, and what it asks for appear on Claude's approval page at `auth.claude.com`.

**3. "In Linked billing, who exchanges the one-time code?"**
The product's back end does. The customer's browser only carries the code from `auth.claude.com` to the back end. Give credit for naming the pattern as the authorization code flow with PKCE, and mark down an answer that has the browser doing the exchange.

**4. "Our app is set up for sign-in. Can any Claude user use it now?"**
Not yet. Opening it to any Claude user means publishing it for review. A complete answer also names the two entry points for Signing in with Claude: signing up from the developer's connector and signing in from the developer's product.